The knowledge-synthesis skill in Anthropic's enterprise-search plugin names four cases where Claude should not deduplicate search results and should keep them as separate items. The first is when the same topic is discussed with different conclusions. The second is when different people express different viewpoints. The third is when the information evolved meaningfully between sources, as with v1 vs v2 of a decision. The fourth is when different time periods are represented.